In March 2027, a gateway engineer at a retailer notices folder paths and user names in requests from Claude Desktop, including from a designer who approves Claude's steps by hand. He wonders which sessions produce this traffic.

These are requests for the Auto mode review, in which the model provider behind the LLM gateway judges Claude's actions. Claude Code's built-in safety check ends on February 16, 2027. After that, while Auto mode is allowed, Claude Desktop 19.9903.1 or later asks the provider for the review, even where **Server-side Auto mode checks** is off, in these sessions:

* Sessions in Auto mode
* Code sessions in **Plan** mode
* Sessions in other permission modes, such as **Manual**, when Claude can act in a browser or the preview pane

Each such request sends session details, such as folder paths and a user name, to the gateway and the provider in the `safeguards` field.